Who should review a system that Claude Fable 5 has been building for several days? A reviewer that has not been part of the working thread tends to do better than the builder critiquing itself. The recommended arrangement is therefore a separate verifier subagent with a fresh context. Write the requirement into the long-run prompt in plain terms, so that self-verification is an explicit part of the Claude Fable 5 task.